Stating what would make an idea wrong is part of every trade suggestion in the morning note format that Anthropic publishes in anthropics/financial-services. Alongside that risk line, a suggestion shows its direction (long or short), the company name, and a thesis of 1-2 sentences together with the catalyst. These entries go under the Trade Ideas heading of the morning-note skill's template, which is included only if there are ideas that day.